The Cyber Verification Program has different conditions depending on an organization's Claude data retention setup. With Enterprise Frontier Safeguards (EFS), Anthropic's beta Zero Data Retention (ZDR) offering with customer-owned storage, the program can be used on some platforms. With Legacy ZDR, the organization needs a data retention exemption that covers the program.